A binder-gauntlet run starts from one target domain, so its report also looks at that domain's surroundings. Leads are re-predicted against the full extracellular region or full domain architecture, and the direction of approach is described relative to the membrane or neighbouring domains. Glycosylation sequons/annotated sites, disulfides and natural variants of the target are noted wherever they fall inside or next to a footprint. The dossier template of this Anthropic skill files these findings under the heading Native context.